**Don't tighter guardrails just slow coding agents down? I assumed Spotify would argue for loosening them.**

Spotify argues the opposite. Its view, presented by Chief Architect & VP of Engineering Niklas Gustavsson at Code with Claude, is that firmer guardrails are "accelerators, not constraints." The session offered this position alongside Spotify's bets on developer experience for agents. It sits next to a related lesson from building Honk, Spotify's background coding agent that runs on the Agent SDK: the same standardization that makes teams effective makes agents effective too.